Someone who wants Claude to check their crypto exchange balances, list their working or finished orders, or open one order and show its fills can find a plugin for that in the Claude marketplace on claude.com. These lookups apply to the account of the signed-in user. The plugin is named Revolut X, and the marketplace presents it with the tagline "Manage your crypto portfolio".